**The `.claude-plugin/types/` directory of a Claude Code mod**

`.claude-plugin/types/` is the folder inside a mod where Claude Code writes TypeScript declaration files. A mod is a plugin with a hooks module whose functions run on events, and it calls for Claude Code v2.1.287 or later. The files are written in two cases: when a mod is loaded from `--plugin-dir` in an interactive session, and when Claude Code loads a mod that Claude wrote for you. They describe the exact events, mods API methods and elements of the version you are running, which lets your editor autocomplete and type-check your hooks.